**Safe to pre-create a Console Admin API key before the Compliance API goes live?**

*I'm an org admin on a standalone Claude Console organization. We plan to flip the Compliance API toggle next week, and I'd like to generate the admin key today so the Activity Feed reader is ready. Fine?*

Wait until the toggle is on. A Console Admin API key (`sk-ant-admin01-...`) receives its Compliance API scopes at the moment you create it, and that set never grows. A key generated while the Compliance API is off comes without `read:compliance_activities`, the scope that reads the Activity Feed, and enabling the API next week won't add it. Turn on the Compliance API first, then create the key on the Admin keys page in the Claude Console and give that key to your reader.